**`effort` and `task_budget` side by side in `output_config`**

`effort` and `task_budget` both live in `output_config` of a Claude Messages API request, and they complement each other. `effort` tunes depth, meaning how deeply Claude reasons about each step. `task_budget` tunes breadth, meaning how much total work Claude does across an agentic loop. The budget is advisory, in beta, and needs the `task-budgets-2026-03-13` header plus a supported model such as Claude Sonnet 5.6. A Python configuration can set both at once:

```python
output_config = {
    "effort": "high",  # depth
    "task_budget": {"type": "tokens", "total": 64000},  # breadth
}
```